Tomasz is wiring up a logistics agent that should keep notes about carriers from one session to the next. He has written a request to create a place for those notes, and he has sent only his credentials, a content type and a version header.

The call he wants is `POST /v1/memory_stores` in the Claude API, which creates a memory store, a named container for agent memories within a workspace. His request is missing one piece. The endpoint is in beta, so each request must carry one of two values in the `anthropic-beta` header: `agent-memory-2026-07-22` or `managed-agents-2026-04-01`. Either value satisfies the requirement, so Tomasz adds a single line:

```bash
-H 'anthropic-beta: agent-memory-2026-07-22'
```